Reviewing contracts, triaging incoming NDAs (non-disclosure agreements), running compliance workflows, preparing legal briefings and sending templated responses are tasks that an in-house legal team can automate with a plugin from Anthropic. All five are adjustable, so they follow the organization's own playbook and the level of risk it tolerates. The plugin that covers them is the Legal Productivity Plugin, in the anthropics/knowledge-work-plugins repository.